**Q: Our site sends `X-Frame-Options: SAMEORIGIN`, and it won't load inside our MCP App in Claude. I take it we have to strip that header out entirely?**

You can leave it in place. The `X-Frame-Options` console error appears when your site sends `DENY` or `SAMEORIGIN` in that header and has no `frame-ancestors` directive. The fix is to add the directive, with two entries: `https://claude.ai` and your connector's sandbox host, which is the host under `claudemcpcontent.com` that serves your MCP App's views.

A browser that receives both headers obeys `frame-ancestors`, so the added directive decides who can frame the site. The sandbox host differs per conversation unless you set `ui.domain`, and even then you shouldn't depend on one shared host in every conversation.